A wedding-planning app lets coordinators pick which Claude model drafts a vendor timeline, and the dropdown includes a "no preference" choice. Picking it makes session creation fail with a 400 error, `agent_model_required`.

The app starts Managed Agents sessions on Claude Platform using `agent_with_overrides`, which replaces parts of an agent's configuration for one session. In that object `null` means "clear this field", and `model` can never be cleared, so `model: null` is rejected. "No preference" should be expressed by omitting the field, which inherits the model from the referenced agent version. In the Python SDK, `None` is the null value, so the key is added only when `chosen_model` is set:

```python
agent_ref = {"type": "agent_with_overrides", "id": agent.id}
if chosen_model is not None:
    agent_ref["model"] = chosen_model

session = client.beta.sessions.create(
    agent=agent_ref,
    environment_id=environment_id,
)
```